**Q: I'm on an API key. Claude Code asked me to approve my org's settings, I said no, and it quit. Bug?**

No, that is intended. Server-managed settings are the configuration a Team or Enterprise organization delivers to Claude Code, and some of them need the user's consent. Claude Code v2.1.315 or later can skip the approval dialog only for qualifying Team or Enterprise claude.ai logins saved by `/login` or `claude auth login`. Every other interactive session that can display the dialog asks before applying settings that need approval. Sessions that fetch the settings with an API key, with the `CLAUDE_CODE_OAUTH_TOKEN` variable, or through a Claude apps gateway sign-in all belong to that group. If you reject the settings in such a session, Claude Code exits.